# Timeline: A Claude Skill from Submission to Its First Update

Publishing puts a skill you created into your organization's library. It's available on Claude Team and Enterprise plans. This timeline follows Omar, whose organization requires review.

**Submission.** Omar opens his skill in Customize > Skills and clicks "Publish to org." Because review is required, he chooses how he'd like it offered: Available to install, Installed by default, or Required. He picks Installed by default, adds optional release notes for the reviewer, and submits.

**Waiting.** The skill's status reads pending. Omar continues to use and edit his copy, and he could withdraw the submission if he changed his mind.

**Review.** An owner, or someone with permission to review requests, checks the skill. The first pass comes back as changes requested, with the reviewer's note displayed. Omar's offering choice is only a proposal: the reviewer sees it preselected, may change it, and also decides whether everyone or specific groups receive the skill.

**Approval.** Once the skill is approved, Omar gets an email, and the status shows published. The organization now manages the skill.

**Update.** Later, Omar improves the skill and publishes again. The new version faces the same review, and his colleagues keep running the approved version until the update is approved.

Two organization settings alter this sequence. Without a review requirement, the skill is published to the library, and everyone in the organization can install it. With security scanning turned on, others don't see the skill listed until it passes the scan, which usually takes a few minutes.